**Profile shows as non-promptable: did I break something?**

*I picked No on the Claude Console's end-user question with EFS selected, and the resulting user profile is marked non-promptable. We had no approved profile before this. Mistake on my part? And can I use it already?*

Nothing went wrong. On Claude Platform, when an application has no approved user profile and you answer **No** with Enterprise Frontier Safeguards (EFS) selected, the Console creates or selects the profile, and that profile is marked as non-promptable.

The mark is not the approval, though. You still wait for Anthropic to approve the profile, and your account team handles follow-ups. Once approval arrives, send test requests before real traffic.